Someone using Claude Code's fullscreen rendering might like scrolling with the mouse wheel yet not want a click to move the cursor, open a link, or expand tool output. Claude Code v2.1.195 and later can drop click, drag, and hover handling while the wheel keeps scrolling: set the environment variable `CLAUDE_CODE_DISABLE_MOUSE_CLICKS` to `1`. Check that `CLAUDE_CODE_DISABLE_MOUSE` isn't also set, since it turns off mouse tracking and wins when both variables are present.

```json
{
  "env": {
    "CLAUDE_CODE_DISABLE_MOUSE_CLICKS": "1"
  }
}
```